A designer who volunteers for a youth rowing club has been asked to find a tool for drafting a new club emblem. Before suggesting anything to the committee, he wants to know one thing about each candidate: whether its drawings come out of a model that generates pictures.

For the Logo Generator plugin in the Claude marketplace, the listing answers this directly. It says: "Brand marks drawn without a generative media model." That is the listing's own claim about how the plugin works. A brand mark here means a vector symbol and a wordmark, which the plugin draws from a brand name and palette and saves in the user's MegaScenes library.

In his note to the committee, he can quote that sentence and attribute it to the plugin's marketplace listing.